**Q: A coworker told me that with MCP TypeScript SDK v2 I can skip the try/catch in each tool and just let upstream API errors be thrown. Is that true?**

Your coworker is right. v2 of the SDK (`@modelcontextprotocol/server`) turns anything a tool handler throws into a result marked `isError: true`, and the text of that result is the error's `message`. For this reason the v2 guide in Anthropic's mcp-builder skill says handlers can let upstream API errors propagate. Because the `message` becomes the result text, the same guide writes messages that say how to recover, such as "Rate limit exceeded. Wait a minute before making more requests."